**Decision guide: which CREparser Deal Review check answers which question**

CREparser Deal Review is a commercial real estate connector in the Claude marketplace. Its listing describes a range of checks, and each one fits a different question a reviewer might bring to a deal.

*Does the rent roll agree with the leases?* The connector ties each rent roll unit out against its lease.

*Do the operating numbers add up?* It checks the totals and NOI (net operating income) of a T12 operating statement, one month at a time.

*Can the offering memorandum be trusted?* Its claims are tested against the property's own documents.

*What does the loan require, and when?* The loan's terms, reserves and deadlines are abstracted into a summary.

*Do documents built on a lease match it?* Estoppel certificates, CAM (common area maintenance) reconciliations and tenant ledgers are each checked against the leases they rely on.

*Is the appraisal's math right?* The connector abstracts the appraisal and tests its valuation arithmetic.

*Did the signed lease keep the negotiated terms?* A letter of intent or a term sheet is compared with the signed lease.

*Whose permission does a transaction need?* A consent sweep runs across a portfolio and identifies which leases need the landlord's consent for an asset sale, a merger or a change of control.